How much JSON does a tool-restricted agent take in Claude Managed Agents (beta `managed-agents-2026-04-01`)? Three top-level values can be enough. One labels the agent, for example `"Restricted Agent"`. Another picks the model, for example `"claude-opus-5-6"`. The third is an array holding the `agent_toolset_20260401` entry, and the restrictions themselves are written within that entry as `default_config` (toolset-wide settings) and `configs` (per-tool settings). In the body of `POST https://api.anthropic.com/v1/agents`, these three fields are `name`, `model` and `tools`.